`ga4-key-event-rate-contract` is included in GA4 Skills by Automations.app, a read-only Claude marketplace plugin for Google Analytics 4 (GA4). It reviews GA4 key-event rate calculations, named key-event metrics, repeat events, denominators, and compatible funnel/conversion reporting. The skill carries out this review without overclaiming conversion rates.